**Briefing for operations leads: the `/process-doc` command**

*What it is.* `/process-doc` is a slash command in Anthropic's Operations plugin, a plugin designed primarily for Cowork, Anthropic's agentic desktop application, that also works in Claude Code. The command documents a business process as a standard operating procedure (SOP).

*How it is called.* The usage form is `/process-doc $ARGUMENTS`. The argument is a process name or a description of the process, as the hint `<process name or description>` indicates.

*When it applies.* The skill behind the command lists four occasions. A team may need to formalize a process that exists only in someone's head. It may need a RACI (a matrix of who is Responsible, Accountable, Consulted and Informed) to clarify who owns what. It may need an SOP for a handoff or an audit. Or it may want to capture the exceptions and edge cases of how work actually gets done.

*What comes back.* The output is a Markdown document. A header line at the top gives the Owner, the Last Updated date and the Review Cadence, which is either quarterly or annual. The body runs from Purpose and Scope through RACI Matrix, Process Flow and Detailed Steps, and closes with Exceptions and Edge Cases, Metrics, and Related Documents.

*What a project tracker adds.* If a project tracker connector is connected, shown in the skill as the placeholder `~~project tracker`, the skill tells Claude to do two more things. One is to link the process to related projects and workflows. The other is to create tasks for process improvement action items.